The **Session history** button sits at the top of the chat panel in the Claude Code VS Code extension and gives access to past conversations; click one to resume it. Each conversation with Claude is saved as a session, so you can come back to a task or work on several side by side. If the button isn't visible, click the Claude icon in the Activity Bar to open the sessions list.